# Curative, 2020 to 2026: a timeline from testing lab to agent-run contracting

This timeline follows Anthropic's article "How Curative is building a national provider network with agents on Claude," written by Camy Pearson and Michael Segner for the series "How startups build with Claude."

**2020.** Fred Turner (CEO), Isaac Turner (CTO) and Tami Wilson-Ciranna (President) founded Curative as a lab startup. By the company's internal estimates, it ended up processing 10% of all US COVID-19 tests.

**2022.** Curative launched its health plan. It sells the insurance to employers, and members pay $0 copays and $0 deductibles for in-network care once they complete a Baseline Visit.

**2025.** The contracting team signed 2,100 provider contracts over the whole year. Fred Turner said that at 2,000 a year, the company realized a national network "would still be a 30-year build." According to the article, hiring alone couldn't close a gap that size.

**December 2025.** Curative counted 165,000+ members and 1,200+ employers. The article also reports a $150M Series B at a $1.275B valuation.

**2026.** Thirteen engineers rebuilt the company's claims, prior authorization and finance systems with Claude Code. The team had once sized a claims system alone at 100 engineer-years.

**November 10, 2026.** Anthropic published the article. By then Gwen, Curative's agent for negotiating provider deals, had been used to sign 23,000 contracts, and 2,000 to 2,400 new ones were arriving each week. The article described a hierarchy of agents on Claude that signed contracts about 50 times faster than the team did in 2025, on a stack made up of the Claude Platform, Claude Code and a bespoke claims system.